**Briefing: scopes for the Zoom Marketplace App API**

This briefing reports how the Zoom plugin for Claude, in Anthropic's knowledge-work-plugins repository, maps Marketplace App endpoints to granular OAuth scopes (per-endpoint scope strings) in `granular-scopes.md`.

*Creating and removing apps.* Creating apps is listed with three scopes: `marketplace:write:app`, `marketplace:write:app:admin` and `marketplace:write:app:master`. Deleting an app has no delete scope and appears with `marketplace:write:app` and `marketplace:write:app:admin`. Enabling or disabling a user's app subscription is listed with `marketplace:write:app:admin` alone.

*App requests.* Getting an app's user requests uses `marketplace:read:app_request:admin`, updating a request's status uses `marketplace:update:app_request:admin`, and adding app allow requests for users uses `marketplace:write:app_request:admin`. The pre-approval setting is updated with `marketplace:write:app_pre_approve:admin`. Getting one user's app requests is listed with `marketplace:read:list_user_app_requests` and `marketplace:read:list_user_app_requests:admin`.

*Lookups and links.* Three endpoints list only an `:admin` scope: listing apps (`marketplace:read:list_apps:admin`), getting API call logs (`marketplace:read:list_api_logs:admin`) and generating a Zoom App Deeplink (`marketplace:write:app_deeplink:admin`). Three kinds of lookup list both a plain and an `:admin` form: app information (`marketplace:read:app`), user entitlements (`marketplace:read:list_user_entitlements`) and a user's custom field values (`marketplace:read:custom_fields`).

*Plain scope only.* Two endpoints show no `:admin` form at all. Rotating a client secret uses `marketplace:update:client_secret`, and sending app notifications uses `marketplace:write:notifications`.